Two lists of approved remote servers exist at a university research lab: a short one in server-managed settings and a longer one left on the lab workstations. The systems administrator expected a host to need both approvals, yet a student reached a server that appears only on the longer list.

The explanation is in how Claude Desktop combines managed sources. The lab's highest-ranked managed source contains:

```json
{
  "managedSourcesBehavior": "merge"
}
```

With that value, Desktop combines the server-managed `sshHostAllowlist`, the permitted hosts for SSH sessions in the Code tab, with the computer's list. It can then allow a host that just one of the two lists names. The administrator's fix is to give every managed source an identical `sshHostAllowlist`, so that combining them adds no host beyond the intended set.